Mara runs a small translation agency, and her in-house tool has been sending client documents to Claude Platform for months. She keeps a hand-edited spreadsheet of everything uploaded, and it has drifted out of date. She wants the real inventory.

The Claude API's beta Files API has an endpoint for this: List Files, called as `GET /v1/files`. The response holds a `data` array of `BetaFileMetadata` objects, which are metadata records that describe each file, such as its ID, filename and size. The list is paginated, so the response also carries `next_page`, a cursor for fetching the following batch. It is null when no more results exist.

```bash
curl https://api.anthropic.com/v1/files \
    -H 'anthropic-version: 2026-10-21' \
    -H "Authorization: Bearer $ANTHROPIC_API_KEY"
```

Mara can rebuild her spreadsheet from `data` and follow `next_page` until it comes back null.